A plant's certifications, its supplier requirements and its list of who may supply what are all collected in one step of the Claude for Manufacturing setup. Claude records certifications with their revision (ISO 9001, AS9100, IATF 16949) and the quality clauses suppliers must meet, namely material certs, first article inspection, PPAP submission level and audit right-of-access. It also records terms for payment, freight, packaging, liability and tooling ownership, plus approved sources per commodity such as castings, bar stock, heat treat and black oxide. That step is interview group 8 of the plugin's `onboarding` skill.